**Requests through our Claude Enterprise MCP tunnel are failing since a CA was revoked. Quickest fix is re-adding it, right?**

Only if its key is safe. Never add a certificate authority (CA) again if its key could be exposed; in that case the engineer has to replace it. The failures themselves are expected: when a CA is revoked, requests fail immediately on any install that still uses it, and they keep failing until an Owner adds the CA again or the engineer who runs the tunnel stack replaces it. If you found the revocation while checking the tunnel after a token leak, follow the "If the CA was revoked" procedure, with new connect tokens deployed first if a connect token leaked.